**Q: I'm new to tool use with thinking on Claude Sonnet 5.5. After I run the tools, can my second API call contain just the results, without the tools and thinking settings?**

Send the whole history and repeat the settings. In the Claude Cookbook's Python example of extended thinking with tool use, the follow-up request uses the same model, token limit, thinking configuration, effort and tool list as the first request. Its `messages` value is the full conversation: the user's question, Claude's assistant turn unchanged, and the user turn with the tool results.

```python
MODEL_NAME = "claude-sonnet-5-5"
MAX_TOKENS = 16000
EFFORT = "xhigh"

response = client.messages.create(
    model=MODEL_NAME,
    max_tokens=MAX_TOKENS,
    thinking={"type": "adaptive", "display": "summarized"},
    output_config={"effort": EFFORT},
    tools=tools,
    messages=full_conversation,
)
```

On Claude Sonnet 5.5, a thinking block is bound to the system prompt, tools array and earlier messages that produced it, so leave those unedited between requests.